Claude Managed Agents (beta) is not eligible for HIPAA, and that holds for all of its sub-features, including event deltas, the live previews of agent response text. The product is also not eligible for zero data retention (ZDR), except for self-hosted Managed Agents under Legacy ZDR. This data handling status applies to three endpoints:

- `/v1/agents`
- `/v1/sessions`
- `/v1/environments`